One call answers which usage credit limit applies to each member of a Claude Enterprise organization and where it comes from. It returns a SpendSummary row per current member in `data`, most recent joiners first, and leaves out people who have left. A row whose `source.type` reads `seat_tier`, `rbac_group` or `organization` belongs to a member inheriting a default with no per-user override. Paging ends when `next_page` is `null`. In the Claude Enterprise Admin API, a public beta for Enterprise plans with usage credits enabled, this call is `GET /v1/organizations/spend_limits/effective`, using a key with `read:spend_limits`.